Covering for a colleague on leave, an associate advisor is asked during prep whether the risk analysis should use a portfolio saved last year or a new one. He doesn't see why it matters, since both belong to the same family.

The `/pre-meeting` skill in Anthropic's Claude for Financial Advisors plugin has Claude give the trade-off in one line before the options. A saved portfolio is a point-in-time artifact that answers "how this looked then", while today's holdings answer "how it looks now".

The choice follows from what the meeting needs. Picking last year's portfolio yields figures on its holdings as they were saved, cited to its date. Picking today's holdings means saving a new portfolio to the advisor's library, because the analytics platform reads saved portfolios. He can also leave the analytics out of the prep.